**Why an approval prompt may not appear in the Claude Agent SDK**

A tool call that no earlier permission step has approved normally reaches the application so that a user can decide on it. That handoff is not guaranteed in every setup, however. Certain configurations, `dontAsk` mode among them, cause Claude Code to skip the application's approval callback. The callback in question is the one supplied in the query options as `canUseTool` in TypeScript or `can_use_tool` in Python.